Default blocks in Claude's Microsoft 365 connector affect organizations that used the connector before write tools, or the Teams write tools, launched. Some of their write tools are blocked by default until at least December 9, 2026. Admins can choose a setting for each one in Organization settings > Connectors, and a tool set to Always allow turns on right away. On or after December 9, 2026, any such tool an admin hasn't changed will be set to Always ask, unless the whole connector is Blocked. Organizations that have enabled HIPAA aren't part of these changes.